**What comes with SVG Logo & Icon Maker, and does any of it connect to an outside service?**

The SVG Logo & Icon Maker plugin in the Claude marketplace includes two components. The first is Pagespool for Inkscape, and it is the one with a listed outside connection: it connects to `api.pagespool.com`. The second is `svg-export`, which is meant to be used before drawing or converting an SVG that has to become a PNG, PDF or EPS file. Both appear under "What's included" on the plugin's listing on claude.com, and the plugin as a whole produces logos, icons, badges and labels in those file formats.